A mute button in a Zoom Video SDK for Web app calls `muteAudio()` and `unmuteAudio()`, while `startAudio()` and `stopAudio()` begin and end audio. Turning video on and off takes `startVideo()` and `stopVideo()`. In the Zoom plugin's video-sdk/web skill, all six are awaited calls on the same object, the media stream that `client.getMediaStream()` provides once the session has been joined.

```javascript
await client.join(topic, signature, userName, password);
const stream = client.getMediaStream();
await stream.startVideo();
await stream.startAudio();
await stream.muteAudio();
```